An API key must never go into the chat when a founder launches an agent on Claude Managed Agents with Anthropic's guided skill. If the shell environment already holds the key, no one asks for it at all. If it does not, the founder opens a file that Claude has created in advance, reaches it by its absolute path and pastes the key there. That file is `my-agent/.env`, set to chmod 600, and the rule belongs to the launch-your-agent Claude Code skill.